**`prefix_binding_mismatch` on Claude Opus 5.5 with blocks from other models**

`prefix_binding_mismatch` is the Claude API's report that a `thinking` block was dropped because the conversation before it changed. It is not limited to a model's own blocks. In an observation dated 2026-10-14, a block produced by Claude Sonnet 5.5 or Claude Haiku 5.5 was replayed to Claude Opus 5.5. After an edit to the first user message, the block was dropped with `prefix_binding_mismatch`. The same replay over an untouched history returned `[]`, meaning no findings.